**Q: My display is huge. I figured the TypeScript SDK shrinks screenshots before upload, and that for zooming I could just crop the shrunken picture. Correct?**

Neither assumption holds. The Anthropic TypeScript SDK never resizes an image that your computer toolset driver (a subclass of the beta class `BetaAbstractComputerToolset20260801`) returns from `screenshot` or `zoom`. The API rejects an image that exceeds the model's image limits, so scaling a large display down to fit is your driver's work.

For `zoom`, capture the requested region at display resolution. Do not cut it out of the scaled screenshot. In practice, the full-screen capture is the one you scale, while a zoomed region is taken from the display's own pixels and must also stay within the model's image limits.